A university communications office uses Claude in a Slack channel shared with the library's workspace. One librarian keeps getting a private notice, "Claude can't work with you in this conversation", so she has been asking a coworker to relay her questions. The university has only one Claude organization paired anywhere in its Enterprise Grid.

That detail decides the fix. Claude Tag checks the sender's workspaces before acting in a Grid-shared channel, and when no other Claude organization is paired in the Grid, the admin has two options. One is to add the librarian to a workspace already paired to the university's Claude organization. The other is to pair her workspace to that organization.

If the fix worked, her next mention of Claude doesn't get the notice. Grids where another Claude organization is also paired need a different remedy.